# Review comments on a Compliance API onboarding checklist

A colleague drafted the checklist below for a Claude Enterprise integration that reads roles and organization settings from the Compliance API (`/v1/compliance/*`).

```text
1. Reuse the sk-ant-api03-... key from the chat app.
2. If that fails, pick the parent organization in Claude Console
   and create an Admin API key.
3. Call the role and settings endpoints with the Admin API key.
4. Use the same key on Claude Platform on AWS.
```

**Line 1.** Keys beginning `sk-ant-api03-` are regular Claude API keys for calling Claude models. Compliance endpoints take a Compliance Access Key (`sk-ant-api01-...`) or an Admin API key (`sk-ant-admin01-...`).

**Line 2.** Nobody will be able to pick the parent. A Claude Enterprise parent organization handles identity for its linked organizations, has no workloads, and is not shown in Claude Console. The list contains only the linked Claude Console organizations.

**Line 3.** Expect a 403 `permission_error` here. Role and effective-settings endpoints require `read:compliance_org_data`, the scope that also covers organizations and groups. A Console Admin API key cannot carry it, while a Compliance Access Key made in claude.ai can.

**Line 4.** On Claude Platform on AWS, and on Claude Models on Google Cloud (Anthropic managed), calls use the platform's credentials in place of a key.

Suggested rewrite:

```text
1. Primary owner or an organization owner creates a Compliance
   Access Key in claude.ai with read:compliance_org_data.
2. Call the role and settings endpoints with that key.
3. On Claude Platform on AWS, use the platform's credentials.
```